A handler that treats every `session.thread_status_*` event on the primary thread as news about the primary thread will misreport state once a dynamic workflow is running. In Claude Managed Agents (beta), run threads send their status changes there too, along with `session.thread_created`, though their message events don't follow. Webhook consumers hear about run threads as well, as with any child thread. The fix is to attribute each status event to the thread named in its `session_thread_id` before acting on it.